**Q: We keep shared schemas on our own host and would love for MCP tool definitions to reference them by URL. Is that flat-out banned?**

It is allowed as an explicit opt-in. SEP-2106, the Model Context Protocol (MCP) proposal created on 2026-01-06, forbids automatic dereferencing of network `$ref` values (schema references that point outside the document), but says implementations MAY offer a mode that fetches non-local `$ref`s.

That mode MUST be disabled by default. It also SHOULD:

- enforce an allowlist of hosts, or at minimum reject loopback, link-local and private network addresses;
- apply timeouts and size limits;
- log the URIs it dereferences.

These controls address the risk that a malicious tool definition makes the host fetch internal endpoints or oversized payloads. Because the mode is optional, other implementations may not offer it, and a schema that fails to validate over an unresolved external `$ref` SHOULD be rejected.